**Admin API keys and three changes to their creator's account**

An Admin API key is owned by the Claude Enterprise organization rather than by a user, and one created in claude.ai never expires. As a result:

- **Removal from the organization:** the creator's access ends, and the key goes on working.
- **Deprovisioning through the identity provider:** the outcome is the same.
- **Role downgrade:** the key stays active, with the scopes it was originally given.